Per-message `output_config` gives Claude Haiku 5.5, on supported platforms, a way to move to another effort level during a conversation with the prompt cache preserved. Effort is the setting for how many tokens the model spends. The feature depends on the thinking mode: while a request carries `thinking: {"type": "disabled"}`, a per-message `output_config.effort` that names a different level returns a 400 error. Adaptive thinking is required for effort to vary from one turn to the next.